Which Drive files Claude can reach depends on whose Google account is signed in. If that account can't open a file, Claude can't get to the file either. Two coworkers who both connect Drive to Claude each sign in separately, so Claude's reach for each of them follows that person's own account. This is how the Google Drive connector works, and Google is the company that both builds and operates it.